**Is a zero-value `DiagnosticsParam{}` enough to switch on cache diagnostics?**

*Go habit says an empty struct is the natural "on, with defaults" value, so that's what my opening request to Claude carries. Is that fine?*

It isn't: in the Claude Go SDK, an empty `anthropic.DiagnosticsParam{}` sends nothing at all. Prompt cache diagnostics are used by sending the `Diagnostics` field on every turn, and since the opening turn has no earlier message to point to, it needs an explicit null in `PreviousMessageID`:

```go
import "github.com/anthropics/anthropic-sdk-go/v2/packages/param"

// opening request
params.Diagnostics = anthropic.DiagnosticsParam{
    PreviousMessageID: param.Null[string](),
}
```

`param.Null[string]()` comes from the SDK's own `packages/param` package, imported above. Every later request carries `Diagnostics` as well, with the previous response's ID in place of the null.